Declaring the type of a bearer token is not mandatory when calling the Snowflake SQL API v2, because Snowflake can work out the type from the token itself. A client that does want to state it chooses among `KEYPAIR_JWT`, `OAUTH` and `PROGRAMMATIC_ACCESS_TOKEN`. According to the snowflake-api skill in Anthropic's claude-tag-plugins repository, the header that carries that value is `X-Snowflake-Authorization-Token-Type`.